Priya is writing a dashboard of seat movements for a hospital network's IT group. Her script breaks on some records because the "before" or "after" value is empty, and she is tempted to discard those rows as bad data.

Those rows are meaningful. In the Compliance API feed (`GET /v1/compliance/activities`), a `claude_user_seat_tier_updated` activity records a change to an organization member's seat tier. `previous_seat_tier` holds the tier before the change and `current_seat_tier` the tier after it. Both are optional strings that can be null:

- A null `previous_seat_tier` means the member had no seat assigned before.
- A null `current_seat_tier` means the seat was removed.
- With both filled in, the record shows the tier before and the tier after.

Priya therefore labels the first kind "seat assigned", the second "seat removed", and the third "tier changed", keeping all three in her counts.